**Decision guide: does Basic Music cover what you want?**

The Claude plugin marketplace on claude.com includes a plugin called Basic Music. This guide matches common playing needs against the six things that the plugin's listing says it offers.

| If you want to... | Basic Music lists... |
|---|---|
| Find where your fingers go for a chord | Chord shapes |
| Swap a hard chord for a simpler one | Easier chords with a capo |
| Set your strings to particular pitches | Tunings |
| Work on how you sweep the strings | Strums |
| Keep steady time | A metronome |
| Have a piece of music to try | Songs to play |

A capo is a clamp fixed across the strings to raise their pitch, and a metronome marks a regular beat.

Consider a player who struggles with one chord and also tends to speed up. Two of Basic Music's listed offerings match those problems: easier chords with a capo for the first and the metronome for the second. A player who simply wants material would look to the songs.

If authorship or verification matters to your choice, the listing states both. Basic Music carries the "Anthropic verified" label, and its credit reads "Made by system operator."